**Q: What do I install to let the Claude Code CLI control my Mac's screen?**

There is no server to add. The feature, computer use, ships as a built-in MCP server named `computer-use`, which is off by default. In a project where it shows as disabled, open the MCP menu from an interactive Claude Code session:

```text
/mcp
```

Select `computer-use` in the server list and choose **Enable**. If Claude Code asks **Turn on computer use?**, choose **Turn on**. The first time Claude uses your computer, you're prompted for the macOS Accessibility and Screen Recording permissions.

You need macOS 14 or later and a Pro, Max, or Ultra plan. Team and Enterprise have it in public beta, which requires Claude Code v2.1.336 or later and an Owner turning it on for the organization.